**Q: I keep attaching the same three files to every new conversation with Claude. Is there a way to upload them once?**

Yes, put them in a project's knowledge base. In a Claude project, the knowledge base sits on the right side of the project's main page, and anything uploaded there is used across all of your chats within that project.

Click the "+" button to add content, then upload the relevant documents, text files or code snippets. Claude processes that material and uses it as context whenever you chat inside the project. For your case, create or open a project, add the three files once, and start your new conversations from within that project instead of as standalone chats.